Tomás administers tools for a game studio. The studio hosts its own build-status tool server at a public URL, and it doesn't appear among the services offered when he tries to add one for Claude.

Claude Tag connects an unlisted MCP server through a custom connector. In **Organization settings > Claude Tag**, on the **Claude's connectors** tab under **Claude's access**, Tomás clicks **Add** and then:

1. Selects **Custom connector** and sets **Credential type** to **MCP Connector**.
2. Chooses the server if the picker lists it.
3. Otherwise selects **Add custom connector…**, enters the server's URL, and clicks **Verify connector**.

The third step also adds the server to the organization's **Connectors** page. If **Register anyway** appears, Tomás should check the URL before he clicks it. He finishes by signing in to the server or entering fixed headers.